Repeating asyncio diagnostics from an M5Stack device sitting at its pairing screen do not mean that it has hung. According to the m5-onboard skill in Anthropic's cwc-makers plugin, this idle heap-debug loop is normal output while the device waits there. The messages are printed by the firmware that the skill flashes, UIFlow 2.0.